`blast-radius` is a Claude Code mod, a plugin with a hooks module, found in the `claude-code/mods/` folder of the anthropics/claude-code-playground repository. It holds a risky shell command and shows what that command would change. The repository lists `rm -rf`, `git reset --hard`, a force push and a migration as such commands. The mod presents two buttons, Proceed and Cancel. It is a personal setup shared as-is.